Input isolation is a defense against prompt injection described in Anthropic's guide "Zero Trust for AI Agents." It treats every natural-language input an agent receives as untrusted. Text typed by users, uploaded documents and retrieved content all go through validation before they are allowed to influence the agent's behavior. As evidence, the guide cites Microsoft's Spotlighting technique, which clearly delimits untrusted content and reduces the success rate of indirect injection attacks (those arriving through external data sources) from over 50% to under 2%.